**Aggregating chat project activity over many days**

Adding up daily rows by hand would count the same person once for every day they appeared. The Claude API avoids this with rollup mode: each entity gets a single row for the full range, addable counters are totaled across the days, and distinct counts are not summed where that could double-count. Claude Enterprise organizations with a `read:analytics` key turn on rollup mode at `GET /v1/organizations/analytics/apps/chat/projects` (Get Chat Project Usage, beta) by replacing `date` with `starting_date`, an inclusive UTC YYYY-MM-DD value from 2026-01-01 onward.

```
GET /v1/organizations/analytics/apps/chat/projects?starting_date=2026-04-01&ending_date=2026-05-01
```